Seeing a streamed message's event deltas in the Claude Console depends on timing: the Deltas view is offered for a message that streamed while the session page was open. For any raw event on the current thread of a Claude Managed Agents (beta) session, you can select it and read its JSON, with events kept in the sequence the server sent them. Both views are found under Events, a tab of the session viewer's Inspector side panel.